Zero data retention status for Claude's search results feature is Eligible, with one qualification: restrictions apply to Covered Models. The feature in question is the `search_result` content block, which supplies your documents to Claude along with a source and title so that responses can cite them. Although search results work on every model, that broad availability doesn't remove the Covered Models restrictions on zero data retention.